A risk officer at a sovereign investor suspects that several of her funds own stakes in the same companies and sectors, so the portfolio may be more concentrated than the fund list suggests.

To check, she can use `chronograph-look-through-exposure-scan` from the Chronograph LP plugin in the Claude marketplace. Look-through exposure means the underlying exposure beneath the funds. The scan aggregates it across funds for an LP, the limited partner or investor, along six dimensions: company, sector, geography, vintage, strategy and currency.

It also surfaces concentration, using the Chronograph top-exposures tool. The company and sector dimensions answer her original worry directly, while geography, vintage, strategy and currency let her examine overlap she had not yet considered.